**How `.env` values get into the MCP tunnel's containers**

No image address, tunnel ID or tunnel domain is typed directly into the reference Compose file of a Claude Enterprise MCP tunnel. Those values live in `.env`, and each service refers to them by variable name followed by a colon and a question mark inside the braces. The proxy service gets its image and its domain flag like this, and the tunnel client gets its image and tunnel ID the same way. The shared syntax is `${VAR:?}`.

```yaml
  mcp-proxy:
    image: ${PROXY_IMAGE:?}
    command: ["-config=/etc/mcp-gateway/config.yaml", "-tunnel-domain=${TUNNEL_DOMAIN:?}"]

  tunnel-client:
    image: ${TUNNEL_CLIENT_IMAGE:?}
    environment:
      TUNNEL_ID: ${TUNNEL_ID:?}
```